**What a threaded Messages API request must include**

Sending only new messages to Claude on each turn takes two additions to a Messages API request: a `thread` parameter in the body and a beta header. A continuing turn names the response it follows:

```json
"thread": {"type": "continue", "previous_message_id": "<previous id>"}
```

The body parameter is one half of the setup. Because this feature, message threads, is in beta on every supported model, the request must also carry the header value `message-threads-2026-08-12`.